The iteration protocol of the scientific-problem-selection Meta-Framework in Anthropic's Bio-Research plugin gives three steps for a minor refinement. First, the researcher updates the specific document concerned, for example by adjusting the parameter strategy. Second, the researcher checks downstream effects by asking whether the change alters anything else. Third, the researcher updates the integration document so that everything stays coherent.